How many helpers did the agent delegate to? An architecture firm's materials-research tool answers by counting new threads, and the number comes out higher than the delegations anyone can find.

In Claude Managed Agents, `session.thread_created` has three causes, and only one is a spawned subagent in a multiagent session. The event also fires when an advisor consultation starts, and when a workflow run creates a thread.

Two details separate the cases. An advisor consultation has the thread name `anthropic.advisor`. A thread created by a workflow run has `workflow_run_id` set to that run's id, while on any other thread `workflow_run_id` is `null`. The counter therefore sorts in this way: a non-null `workflow_run_id` goes under its workflow run, the name `anthropic.advisor` goes under advice, and what is left is a subagent thread. A `null` value alone does not prove a subagent, because advisor threads have it too.